TRY, Norway's largest communications group, uses Claude Enterprise in project management and client service for meeting summaries and action item tracking, extracting key insights from complex client documents, translating technical information into clear client communications, and automating routine client communications. Anthropic's case study also lists new business uses: proposal writing assistance, optimization of responses to RFPs (requests for proposals), competitive differentiation strategy, and budget justification and presentation.